**Can I use the Compliance API's list of a project's sessions as a preview of what Delete project will remove?**

Not reliably. For a claude.ai project in the new projects experience, being listed under the project doesn't guarantee that a session gets deleted. The clearest case is a project that was upgraded from a classic project. Sessions from before that upgrade are listed under the new project until the delete, yet they can remain after it. The list can also be off in the other direction: it can leave out some older sessions, and the delete can still remove those. Use the list for exporting what you want to keep, but don't treat it as an exact manifest of the deletion.